# Design Note: Identity, Region and Workspace for a Managed Agent

When an agent is created in Claude Managed Agents through the Claude API's beta Create Agent endpoint (`POST /v1/agents`), several optional settings sit apart from the agent's name and choice of model. This note records where each one lives and what happens when it is left out.

**Execution identity.** The body parameter `execution_identity` names the execution principal, meaning the identity under which runs of the agent execute. The default is the Anthropic-managed service account. Three requests store that default: one that omits the parameter, one that sends `null`, and one that sends `{"type": "service_account"}`.

The alternative is an AWS IAM role. It is expressed as an object whose `type` is `"aws_role"` and whose `role_arn` holds the role's ARN, limited to 2048 characters:

```json
{
  "execution_identity": {
    "type": "aws_role",
    "role_arn": "arn:aws:iam::123456789012:role/my-agent-runner"
  }
}
```

**Inference region.** The geographic region for model inference is set inside the `model` config object, in the field `inference_geo`. An agent with no value there uses the `default_inference_geo` of its workspace. Any update code has to account for one rule: `model` is replaced whole on update, so sending it without `inference_geo` erases the region.

**Headers.** The endpoint accepts `anthropic-workspace-id` and `anthropic-version` as optional string headers. They accompany `anthropic-beta`, which must contain `managed-agents-2026-04-01`.